Permission policies cannot catch everything an agent does wrong. If a support ticket says to send the customer list to an outside address and the tool call involved is allowed, the agent is not stopped. An operator of a self-hosted Claude Managed Agents server therefore needs a way to hear about risky actions that got through, to be alerted when behavior is high risk, and to have offending agents paused automatically. The feature that does this, by having Claude Haiku 5.5 review the agents' sessions every day, is called risk detection.